A wedding-planning marketplace stores Activity Feed data from Claude Platform in one table. The developer maintaining it wants to know which rows she can match against a signed, unchangeable history, and how far back that history reaches.

The Access Transparency transparency log, a beta feature for eligible customers that is read through the Compliance API, is an append-only, cryptographically signed record of two event types:

- `anthropic_access`
- `cmek_preserve`

Each event of those types recorded for her organization after the log was created is appended to it. The log itself is created when the first Access Transparency event is recorded after Access Transparency is enabled.

Her job should select rows of those two types and check them against the log. Such an event on the feed carries `transparency_log_leaf_index`, its zero-based position in the log, which tells her where to verify its inclusion.